**Q: One of our analysts left and her manager wants to see the chats and project material she built up in Claude. Is there a way to get it without inviting her back into the organization?**

Yes, through the Primary Owner. On a Claude Team or Enterprise plan, the organization's Primary Owner can export a removed member's project data and chats, even though remaining members can no longer open her chats or private projects.

Two limits apply. Data retention settings may affect what the export contains, and data exports don't yet include the new version of projects (beta). Her artifacts will be listed as links instead of copies, and private ones may not open.